**Q: Any real numbers on how pricey the frontier Claude tier is next to the setup a cost search ends up choosing?**

There is one concrete reading. In a measured migration, the frontier tier, meaning the model tier above the default top row of the model × effort grid, cost about 7× as much as the configuration that eventually won the search.

That figure comes from a single migration, so don't carry it into a budget as a constant. It illustrates a repeated pattern: the frontier tier has priced above the top row's medium-effort cell, which is why it usually serves as a quality probe. A cost-plausibility screen on your own workload settles whether it is a cost candidate for you.